`MEETING_FAIL_OBF_OWNER_NOT_IN_MEETING` is a join error covered in the Meeting SDK Bot (Linux) guide, part of the partner-built Zoom plugin in the anthropics/knowledge-work-plugins repository. A bot joins with an OBF ("on behalf of") token that belongs to a Zoom user, and this code means that user, the token's owner, is not in the meeting yet. The guide's action is RETRY, since the owner might join soon. Its sample callback detects the case like this:

```cpp
if (iResult == MEETING_FAIL_OBF_OWNER_NOT_IN_MEETING) {
    ownerNotPresentError = true;
}
```